Half of an agent's reply is on screen as a live preview when the connection to a Claude Managed Agents stream is lost. The missed `event_delta` events won't be resent, but the full reply is recoverable. Any buffered events emitted during the gap are in the event history, among them the authoritative `agent.message` that the preview was leading up to. Opening the stream again and listing that history is the reconnect procedure for the Managed Agents beta, and it restores the finished text.